An independent security researcher has confirmed a flaw in the Claude for Financial Advisors plugin and needs to know where to send it and what rules apply to people who report.

Both answers are in SECURITY.md of the anthropics/claude-for-financial-advisors repository. According to that policy, Anthropic runs its security program on HackerOne. Validated vulnerabilities go in through the HackerOne submission form, at this address:

```
https://hackerone.com/4f1f16ba-10d3-4d09-9ecc-c721aad90f24/embedded_submissions/new
```

The guidelines for the program sit on a separate page, the Anthropic HackerOne page at `https://hackerone.com/anthropic`. The researcher can read those guidelines there and, because his finding is already validated, file it with the form. A report submitted through HackerOne reaches Anthropic's security team, the policy says.